A trade journalist checking a draft finds two different automation percentages attributed to the same spend management company and suspects that one is a typo. Both appear in Anthropic's case study on Brex and its use of Claude in Amazon Bedrock. The headline figures say Claude helps Brex automate 75% of expense transactions and save customers 169,000 hours per month on expenses and accounting. The same study also states that Brex automates 60% of expenses, saving customers about 73,600 hours monthly with auto-generated receipts and expense documentation. The wording differs between the pairs: the 169,000 hours covers expenses and accounting, while the roughly 73,600 hours is tied to receipts and documentation. The journalist can keep each percentage with its own hours figure and quote the description that accompanies it.